A product marketer has recorded a stack of customer interviews and is unsure how to phrase what she wants done with them. The Claude marketplace listing for the Eddie AI plugin offers three sample requests to give Claude once the footage is uploaded to Eddie and the project link is shared. One is a search: "Find every answer about pricing." Another sets a length and an opening: "Make a 90-second story that opens on the strongest line." The third asks for a different format: "Cut a vertical version with captions." Each is a plain sentence that states the outcome. Claude responds by reading the transcripts and checking the shots, and Eddie builds the edit.